Shipping labels for a handmade-ceramics marketplace come from a carrier's command-line tool, which needs an API key and has no MCP server. In the prototype, the key sits in the agent's system prompt, and the developer wants it out before launch.

In Claude Managed Agents (beta), the first choice is a vault, the platform's credential store. Save the key as an `environment_variable` credential, the type intended for non-MCP APIs and CLIs that need a secret. The secret is substituted at egress, meaning as the request goes out.

That approach doesn't fit every setup, and self-hosted sandboxes, where tools run in your own infrastructure, are one example. In such cases the secret stays host-side: expose label creation as a custom tool, let your own application call the carrier with the key, and send the tool result back to the session.